**Q: Redacting a memory version on Claude Platform on AWS: `DeleteMemoryStore`, right?**

No. `POST /v1/memory_stores/{id}/memory_versions/{id}/redact` is authorized by the `UpdateMemoryStore` IAM action. The same action covers writes to individual memories:

- creating one: `POST /v1/memory_stores/{id}/memories`
- updating one: `POST /v1/memory_stores/{id}/memories/{id}`
- deleting one: `DELETE /v1/memory_stores/{id}/memories/{id}`

`CreateMemoryStore` and `DeleteMemoryStore` apply to the store as a whole, not to its contents. This affects wildcard denies. A principal under a deny on `aws-external-anthropic:Delete*` can still remove memories and redact versions, and one under a deny on `aws-external-anthropic:Create*` can still add new memories.